**Choosing how much of the closing you do yourself in Claude Tag**

To have Claude finish a Slack thread with no action from you, tie the task to an objective check that Claude can see, such as "Done when CI is green". To keep a sign-off that costs one click, ask for a prepared result: "Draft the status memo and post it here for approval". To keep the decision but spend only one word on it, ask for a choice: "Research approaches A and B and recommend one". In Claude Tag, the wording that sets this is the task's end condition.